**What actually stops the transport provider from reading my tool arguments and results in a Claude Platform MCP tunnel? Is it the outer mTLS?**

The mechanism is inner TLS. In MCP tunnels (research preview on Claude Platform), outer mTLS covers the hop from Anthropic's back end to the tunnel edge on Cloudflare's network. Inner TLS is a second handshake, carried inside the tunnel's plaintext WebSocket stream, between Anthropic's back end and the proxy you run. The proxy presents a server certificate signed by a CA you registered on the tunnel, and only you hold the private key. The edge and cloudflared, the outbound connector, therefore see only ciphertext. Inner TLS terminates at the proxy, which is the first place inside your network where MCP request payloads are readable.